A Claude project keeps reusable files and instructions in one place, and every chat started inside the project uses them. A legal team can store its playbook, its form agreement, and its fallback clauses there, so chats begin from those positions with nothing pasted in. One project might cover an agreement type such as NDAs, another a single matter, and another a policy area such as privacy.